You may raise `MAX_MCP_OUTPUT_TOKENS` in Claude Code and still see an MCP tool's text result saved to a file. A second rule counts characters, not tokens, and the variable has no influence on it. It covers successful, image-free results from foreground calls to tools lacking the `anthropic/maxResultSizeChars` annotation; calls moved to a background task deliver results via the task notification. That rule is the character limit for text results, set at 50,000 characters.